**Replacing the deprecated `location` setting for Vertex in PHP**

PHP code that configures Anthropic's Vertex client with `location` relies on a name that was deprecated on 2026-09-28. The deprecation came in version 0.52.0 of the Anthropic PHP SDK, which at the same time started accepting a different name on that client. When updating such code, the name to switch to is `region`.